`limit` is an optional numeric query parameter on the Claude API's List Skill Versions endpoint, `GET /v1/skills/{skill_id}/versions`. It sets how many results are returned per page. The minimum is `1`, the maximum is `1000`, and the default is `20`. This request asks for pages of 100 versions:

```
GET /v1/skills/{skill_id}/versions?limit=100
```